**Q: If I ask the Claude for Financial Advisors prep skill about "the Harrington IRA," it'll roll that up into the whole household's review, right?**

No. The `pre-meeting` skill tells Claude to "take the advisor's grain literally," where grain means the level the advisor named. A household and a single account are both valid subjects for a review. In the skill's own example, "The Harrington IRA" means that account, while "the Harringtons" means the household. Claude is instructed not to silently widen a named account to its household, and equally not to narrow a household down to one account. To get the family's full picture from this Anthropic plugin, name the household instead of the IRA.